**I keep my legacy code in a different folder from my workspace. Will the Code Modernization plugin's `modernize-transform` command find it?**

Only if it is reachable at `legacy/$system`, where `$system` is the system name you pass in. That path is often a symlink to wherever the code really lives, so the command tells Claude to say in one line where it points before starting, using:

```
readlink legacy/$system
```

If `legacy/$system` does not exist, Claude is instructed to stop and say so, since nothing can run without the code. The fix it gives you is:

```
/code-modernization:modernize $system --source <path to the code>
```